# How to turn off plugins that Claude Code syncs from claude.ai

Plugins enabled for your claude.ai account load in Claude Code as `<name>@synced`. You can switch them off at three widths. The examples use a plugin called `release-notes`.

## One plugin, for you

Run this in your shell:

```bash
claude plugin disable release-notes@synced
```

The **Installed** tab of `/plugin` inside a session does the same job. Either route saves `"release-notes@synced": false` in your user-level `enabledPlugins`, the setting that declares which plugins should be on.

## One plugin, for a project

To keep the plugin out of a project's terminal sessions, put the same key in the project's committed `.claude/settings.json`:

```json
{
  "enabledPlugins": {
    "release-notes@synced": false
  }
}
```

## All synced plugins, in one machine's terminal sessions

Add this to your user settings in `~/.claude/settings.json`. An organization can set it in managed settings instead.

```json
{
  "syncClaudeAiPlugins": false
}
```

Downloads stop. The next time Claude Code starts, the plugins it synced earlier are moved to `~/.claude/plugins/.trash/` and are no longer loaded.

## The exception: required plugins

Turning plugins off one at a time doesn't work on a plugin that your organization marks as required on claude.ai. It loads even if you disabled it earlier, and `claude plugin disable` answers with a refusal:

```
Plugin "<name>@synced" is required by your organization and can't be disabled here. Contact your admin to change it.
```

You can spot such a plugin before trying, because `claude plugin list` labels it `required by your org`.